**What arrives at the proxy from a Claude Code runner**

Registration and polling by a runner (the pod, VM, or container that takes a Claude Code session) go through a proxy in your network by default. HTTPS clones take the same route when the runner lacks Anthropic-managed git, and every request the session sends on this route, Anthropic API calls included, lands there as well. The component receiving this traffic is the self-hosted Agent Proxy.